An education company already has an in-house service that decides who may do what across its internal tools, and it has put that service in charge of access to its course-authoring agents. Staff sign in with Google. An engineer carefully writes an exact allowlist in the server's settings and considers strangers blocked.

The allowlist has no effect here. When your own authorization service replaces the built-in roles of a self-hosted Claude Managed Agents server, the server doesn't read the `roles` entries under `auth.issuers`.

This matters with identity providers that other organizations share. Google and GitHub Actions sign tokens for all their customers under one issuer URL, so outsiders can get a token for your server's audience. With built-in roles, `roles` is what stops them. With the replacement in place, the company's authorization service must refuse outsiders itself, and the check on who belongs has to live in that service.